**Safeguards against discriminatory hiring as a reason to pick Claude**

Human-centered AI, with built-in safeguards that protect against discriminatory hiring practices and ensure compliance, is the aim one frontline workforce management company states for itself. Its Chief Product Officer, Salim Jernite, said Anthropic's values on alignment and trust are a close match for that aim. Anthropic's case study ranks this agreement on responsible deployment as equally important as Claude's capabilities in the decision to adopt Claude. The company is Fountain.